Before her company adds an AI assistant to its chat workspace, an IT administrator has two questions. What will it be able to read? And what do teams actually do with it day to day?

Both topics are on the agenda of Anthropic's on-demand webinar "How Anthropic works with Claude Tag in Slack". Claude Tag is Claude in Slack, addressed as @Claude. For her first question, the session takes a deep dive into permissions and the agent-identity model to explain what Claude can and can't see. For her second, it covers the channels and workflows that Anthropic teams use every day across engineering, data science, and GTM (go-to-market).

Watching the session gives the administrator Anthropic's explanation of Claude's visibility in Slack, along with examples of daily use drawn from Anthropic's own teams, presented by people who built and use Claude Tag.